**`probable_standard`: "Probable, not proven"**

The `probable_standard` flag, set on operation actuals rows by the backflush check in Claude for Manufacturing's `data-consolidate` skill, is described as "Probable, not proven." It says only that the numbers look posted rather than measured, and the plant may know otherwise. The report therefore names what would settle the question: the labor tickets for that operation, or the ERP's backflush setting for the work center involved.